**So Warp's PR review agent just applies a fixed set of review rules that someone wrote once, correct?**

No. According to the claude.com page for the webinar "How Warp builds self improving agents on Claude", Warp's PR review agent refines its own review criteria over time. The webinar gives developer-focused walkthroughs of how it does this, and the agent is among the live demos. It illustrates the broader approach the page attributes to Warp: agents that study how a team corrects them and rewrite their own skills to do better next time.